**Q: I'm new to my company's legal team, and a colleague mentioned TopCounsel by The L Suite, the Claude plugin that recommends outside lawyers. Before I add it, where can I read more about it?**

The TopCounsel by The L Suite listing in the Claude marketplace points readers to two websites for more information: topcounsel.ai and lsuite.co. The first address carries the name of the product, and the second echoes the name of its maker, The L Suite, a community of in-house counsel. On the marketplace listing itself, TopCounsel is described as a way to find the right outside counsel for a specific matter, using insights and rankings from The L Suite.